When customers send a company a data processing agreement (DPA), several terms come up for negotiation: deletion on termination (the number of days, and certification), commitments on data location, whether customers get a veto over subprocessors or only notification, the shortest breach notification window accepted so far, a SOC 2 report versus on-site audits, and whether the company uses its own standard DPA or the customer's paper. These are the processor-side questions in the cold-start interview of the privacy-legal plugin in Anthropic's claude-for-legal repository.